# Ranked Versus Disqualified: Two Outputs Compared

The `trade-study-report` skill in the Claude for Manufacturing plugin produces four outputs when it compares design options. They are the scored comparison table, the decision memo, the constraint compliance summary, and the sensitivity analysis, which gives flip points, the most decision-sensitive criterion and regime-by-regime winners. The table and the compliance summary are the pair that keeps scoring apart from disqualification.

| | Scored comparison table | Constraint compliance summary |
|---|---|---|
| Purpose | Weighs and ranks options | Lists disqualified options separately from ranked ones |
| Shape | Options × criteria, with an explicit rank column | Each disqualified option with the requirement it violated |
| Detail | Raw score beside its contribution (normalized score × weight) | The violated requirement, named |
| Option that breaks a hard requirement | Never appears | Appears here only |

The split comes from Step 5 of the workflow, which checks constraint compliance separately from scoring. An option that violates a hard requirement is "disqualified, not low-scoring." The skill calls mixing the two a common error and keeps them apart throughout.

The table is built to be traced. Every score is cited to its source, the contribution in each cell lets a reader see where a total came from without a calculator, and the rank column means the order need not be inferred from the totals.

It can also be produced early. If the team has filled in the matrix but has no analysis results yet, the skill still delivers the scored comparison and labels it clearly as based on judgment, not on analysis.